**Which endpoint do the ZDR and HIPAA terms for Claude strict tool use attach to, and what are the catches?**

They apply to `/v1/messages`, the Messages API endpoint. Strict tool use is the feature where `strict: true` on a tool definition makes Claude's inputs follow your JSON Schema, and each eligibility carries its own condition.

For zero data retention (ZDR), eligibility is qualified, and restrictions apply to Covered Models. Your prompts and Claude's outputs are not stored, and only the JSON schema is cached, for up to 24 hours since last use.

For HIPAA, the feature is eligible, but protected health information (PHI) must not be included in JSON schema definitions. PHI should appear only in prompts and responses.